**Two folder-list mistakes that strip folders from migrated work**

Every folder can be left out of Claude Desktop's migration to Claude Enterprise if the folder list's sole entry relies on an environment variable, such as `%OneDriveCommercial%`, that isn't set at Claude's startup, because Claude then permits no folder. Sessions also lose their project folders when the Claude files folder is uncovered. Its default is `~/Claude`, or `~/Documents/Claude` on older installs, and the cloud provider app displays it as **Storage folder** in **Settings > Desktop app**. Ahead of the configuration change, administrators fix both in `allowedWorkspaceFolders`, listing the folders where work is kept but never a home folder.